**Expanding thinking shows only a stub**

Lena is learning backend development and wants to read how Claude reasoned about a bug. In an interactive Claude Code session she presses `Ctrl+O` to expand the thinking and finds only a collapsed stub.

That is the default behavior. The Boolean setting `showThinkingSummaries` defaults to `false`, and when it is unset or `false`, the Anthropic API redacts thinking blocks and Claude Code displays the stub. Turning it on gives her full summaries of Claude's extended thinking when she expands with `Ctrl+O`:

```json
{
  "showThinkingSummaries": true
}
```

The key applies to interactive sessions and can go in any settings file. Lena can put it in her user settings at `~/.claude/settings.json`; project, local, and managed settings accept it as well.